**`inline-tools-2026-09-15` compared with `mid-conversation-tool-changes-2026-07-01`**

These two Claude API beta headers both enable tool changes in a system message partway through a conversation, but they cover different methods.

| Method | Header that works |
|---|---|
| Offer or withdraw an already declared tool by name (`tool_addition` or `tool_removal`) | `inline-tools-2026-09-15` or `mid-conversation-tool-changes-2026-07-01` |
| Define a tool inside a `tool_addition` block | `inline-tools-2026-09-15` |

Whether a given header is available depends on the platform. Appending these blocks leaves the original `tools` untouched, which keeps thinking valid on models with preserved thinking.